**I went the API key route for Claude, so I never needed `ant` to log in. Can I still use `ant messages create`?**

Yes, but install the CLI first; choosing an API key does not put `ant` on your machine. On macOS, Linux or WSL, this command installs it:

```bash
curl -fsSL https://platform.claude.com/install/ant.sh | sh
```

The CLI reads `ANTHROPIC_API_KEY` automatically, so with that variable set you can message Claude straight from the terminal:

```bash
ant messages create \
  --model claude-opus-5-6 \
  --max-tokens 1000 \
  --message '{
    role: user,
    content: "List four uses for baking soda."
  }'
```

Here `--model` selects `claude-opus-5-6`, `--max-tokens` is set to 1000, and `--message` takes the role and content. The CLI prints the JSON response.